**Architecture decision record: retrieval before the Claude call for a museum guide app**

**Status.** Accepted.

**Background.** Visitors scan an exhibit code and ask a question. The app knows which catalogue entries apply before any model is involved. Answers come from `claude-opus-5-6` and must name the entry they rely on, so entries are sent as `search_result` blocks, each holding a `source`, a `title` and text for Claude to cite.

**Options.** One option is a custom tool that returns the entries in a tool result. The other places the blocks straight into the user message of a Messages API request.

**Decision.** We use the user message. The content is already in hand, so a tool loop adds nothing and one request yields the cited answer. Top-level results suit four situations: content pre-fetched from your own search infrastructure, results cached from earlier queries, content from external search services, and testing and development. Ours is the first in production and the last in our test suite.

**Consequences.**

1. Citation behavior is unaffected by the choice. With citations enabled, Claude adds `search_result_location` citations by itself whichever route delivered the block. Citations are disabled by default, and all search results in one request must share the same setting.
2. A move to Managed Agents would reopen this decision. That product accepts `search_result` blocks only in tool results, and its `agent.message` events don't include citations.
3. Adding a lookup tool later affects how we resolve citations. The `search_result_index` field numbers every `search_result` block in the request from 0, in order of appearance, across all messages and tool results. With one entry in the opening message, the first tool-returned entry is the second result overall and is cited with `search_result_index: 1`.